**Where a Claude Tag channel's settings come from**

Claude Tag settings for Slack can be stored at several levels, such as the channel, its workspace and the organization's Slack defaults. The channel object, `BetaClaudeTagSlackChannel`, therefore reports the origin of each value next to the value itself. Set Up Slack Channel (`POST /v1/organizations/claude_tag/slack_channels`, a beta endpoint of the Claude API) returns this object, and its `sources` field names the settings level behind `enabled`, `environment_id`, `guest_policy`, `model` and `reply_mode`. Each of those five entries is one `BetaClaudeTagSettingSource` or null.

A source is recognized by its `type`. Three of the types need careful reading.

`slack_default` (`BetaClaudeTagSlackDefaultSettingSource`) points to the organization's Slack defaults. Those defaults have no identifier, so the object is complete as `{"type": "slack_default"}`.

`default` (`BetaClaudeTagDefaultSettingSource`) says that no settings level sets a value and the built-in default applies. The two names look alike but describe different situations: with `slack_default` the organization's own defaults supply the value, and with `default` no level supplies one.

`slack_grid_channel` (`BetaClaudeTagSlackGridChannelSettingSource`) concerns Slack Enterprise Grid. A channel shared across the Grid keeps one Slack channel identifier in every workspace that sees it. This source type means the value comes from the addressed channel as it is set up under another workspace of the Grid. Its `slack` field holds Slack's own identifiers, `channel_id` and `workspace_id`, for the channel under that other workspace.

The remaining types are `slack_channel` for the addressed channel itself, `slack_workspace` for a workspace of the organization, and `slack_parent_channel` for the channel that a code channel was started from.